`/output-style` was deprecated as a Claude Code command in version 2.1.73, released March 11, 2026, and users were directed to `/config` instead. The release also changed when the choice took hold: the output style became fixed at the start of a session. The stated reason for locking it at session start was better prompt caching.